**I use `limit=500` when listing organization users. Can I do the same for saved instructions, and how do I know I've fetched everything?**

No, 500 is above the cap. On the Compliance API user preferences endpoint (beta, Claude Enterprise organizations only), `limit` defaults to 20 and has a maximum of 100. To advance, pass the response's `next_page` value back unchanged as the `page` parameter, with the same `include_unset` and `user_ids[]` values you sent before; changing those returns 400 Bad Request.

You are finished when `next_page` is `null`, which is also when `has_more` is `false`. The row count tells you nothing about the end, since a page can hold fewer results than `limit`, or none at all, with more pages still to come.